A support bot that answers from help articles is more useful when it can point to where a statement came from. On January 23, 2025, Anthropic launched a Claude API capability that allowed Claude to provide source attribution for information. Developers who need that link between information and its source would reach for the capability called citations.